"Tokenomics on AWS: Control and optimize your Claude spend" is organized around two cost comparisons, each showing a before and an after, which Anthropic and AWS will walk through on October 21, 2026. The first deals with admin setup for Claude Code, Claude Enterprise and Claude Desktop on Amazon Bedrock. The second is for builders on the Claude API and follows an existing agent through a cost measurement, a search for savings and a second measurement.